**An ID starting with `sesrsc_` turned up in our logs. What kind of object is that in Managed Agents, and what's it for?**

It identifies a session resource, meaning something attached to a Managed Agents session, such as an uploaded file. The attachment gets its own ID, for example `sesrsc_01ABC...`, separate from the file ID and the session ID. In the Anthropic Go SDK it is `resource.ID` on the value returned by `client.Beta.Sessions.Resources.Add`. You need it to detach the resource: `client.Beta.Sessions.Resources.Delete` takes the resource ID as the argument after the context, while the session ID goes in the `SessionID` field of the params.

```go
if _, err := client.Beta.Sessions.Resources.Delete(ctx, resource.ID, anthropic.BetaSessionResourceDeleteParams{
    SessionID: session.ID,
}); err != nil {
    panic(err)
}
```